**Worked example: a day of Zoom Cobrowse support with Zendesk tickets**

Consider a support team that tracks tickets in Zendesk and uses the Zoom Cobrowse SDK, which lets an agent view and assist a customer's browser. The figures, fix and code below come from the customer support co-browsing guide of the partner-built Zoom plugin for Claude, found in the GitHub repository anthropics/knowledge-work-plugins.

*Estimating the day's cost.* The guide says that Zoom charges per cobrowse minute and that SDK Universal Credits are required, so the estimate starts from minutes. Its sample volume is 100 sessions per day with an average length of 10 minutes:

100 sessions × 10 minutes = 1,000 minutes per day

For that volume the guide estimates about $30-50 per day, depending on the plan. Pricing details are at zoom.us/pricing/sdk.

*Handling a failed start.* A session normally begins with a PIN that is displayed to the customer and then shared with the agent. Suppose a customer reports that no PIN is visible. The guide lists this as a common issue, and its solution is to check that the handler for the `pincode_updated` event is properly attached.

*Closing the ticket record.* After a session finishes, the team adds a note to the Zendesk ticket with `zendesk.tickets.addComment`:

```javascript
await zendesk.tickets.addComment(ticketId, {
  body: `Cobrowse session completed. PIN: ${pin}. Duration: ${duration}`,
  public: false
});
```

The note states that the cobrowse session completed and gives its PIN and duration. The call sets `public: false` on the comment.